**My teammate wants to switch our Claude prompt cache to a longer lifetime. I'd like a number before agreeing. How do we size the benefit on our own traffic?**

If you log request timestamps, you can simulate it. Sort them and count a cache hit whenever the gap to the previous request is at most the TTL, meaning the cache entry's time to live. Reads refresh the entry, which is why the previous request is the reference point. Repeat that simulation once for every cache TTL your platform offers. The difference between the results for the durations is the ceiling for the longer-TTL change on your real traffic. Treat it as an upper bound for ranking this option against other cost levers.